**Q: Can pausing an agent crash a dashboard that only reads sessions? Ours is in Ruby and talks to a self-hosted Claude Managed Agents server.**

It can, because a pause changes the shape of a response field. For every session of the agent that hasn't ended, `status` comes back as an object like the agent's own status object, where your code would otherwise find a string. In C# and Go the field is named `Status`.

The Ruby SDK can throw an error when your code reads that field, and so can the C#, Java, PHP, and Rust SDKs. Handle that error around the read. To inspect sessions during a pause, the Python SDK offers a safe route: loop over `client.beta.sessions.list(agent_id=agent.id, include_archived=True)` and print `session.status`.